Two different fields named `type` appear when the Claude API refuses a beta name with a `400`, and a parser has to pick the right level. The outer one is simply `"error"`. The specific category, `invalid_request_error`, is one level down in the `error` object, next to `message`. The identifier starting with `req_` stays at the outer level as `request_id`. With `body` as the parsed JSON of that response in Python:

```python
body["type"]              # "error"
body["error"]["type"]     # "invalid_request_error"
body["error"]["message"]  # names the rejected anthropic-beta value
body["request_id"]        # "req_011CcnGfC9fELffo2EALu4Wd"
```

Invalid and inaccessible betas both return this shape.